**Q: Converting Zoom raw frames on Windows: I index U and V with the same offset as Y and write bytes as R, G, B. Does that match the Zoom plugin's example?**

Neither part matches. In the YUV420-to-RGB conversion in the Zoom plugin's Windows Video SDK skill, only the luma (Y) plane uses `y * width + x`. The U and V planes share a different index, `(y / 2) * (width / 2) + (x / 2)`. For output, each pixel takes three bytes stored in BGR order for Windows: blue first, then green, then red.

```cpp
int yIndex = y * width + x;
int uvIndex = (y / 2) * (width / 2) + (x / 2);

rgbBuffer[yIndex * 3 + 0] = (unsigned char)B;
rgbBuffer[yIndex * 3 + 1] = (unsigned char)G;
rgbBuffer[yIndex * 3 + 2] = (unsigned char)R;
```

`B`, `G` and `R` here are the converted values, already clamped to [0, 255].